**20 iterations and 5 pause-turn re-entries: which zoom loop has them**

Limits of 20 iterations and 5 re-entries after a `pause_turn` stop belong to only one of the two Python loops in the Claude Cookbook's zoom tool notebook: the one that uses the SDK's `tool_runner` helper. The other loop repeats `client.messages.create` under `while True` and ends only when the model stops. Anyone taking that unbounded version into production should add a cap. Its name is `ask_with_zoom_tool_manual`, and apart from the two missing bounds it matches the runner version on the common path.

```python
def ask_with_zoom_tool_manual(
    images, question: str, verbose: bool = True, model: str = MODEL
) -> str:
```